**What can a UserPromptSubmit hook send back in Python? I only knew about adding context.**

Adding context is one of three options. In the Python Agent SDK, a `UserPromptSubmit` hook returns its event-specific output under `hookSpecificOutput`, using the type `UserPromptSubmitHookSpecificOutput`. The `hookEventName` field must be `"UserPromptSubmit"`, and the optional fields are:

- `additionalContext`, a `str`
- `sessionTitle`, a `str`
- `suppressOriginalPrompt`, a `bool`

You can include any of them and leave out the rest. This callback returns two, using the submitted `prompt` from the hook's input:

```python
from typing import Any
from claude_agent_sdk import HookContext


async def on_prompt(
    input_data: dict[str, Any], tool_use_id: str | None, context: HookContext
) -> dict[str, Any]:
    return {
        "hookSpecificOutput": {
            "hookEventName": "UserPromptSubmit",
            "additionalContext": "The project uses pytest.",
            "sessionTitle": input_data["prompt"][:40],
        }
    }
```